Writing a glossary for an onboarding wiki, Kenji gets stuck on one word in a Terraform output. A workspace's retained safety data is marked "internal", and he can't tell whether that means internal to his company or internal to Anthropic.

The value comes from `inference_data_privacy.safeguards_storage` in the `anthropic_beta_workspace` data source of the Anthropic Terraform provider, which says where data retained by Anthropic's safeguards systems for the Workspace goes. `internal` means no External Storage. The data goes to Anthropic's storage or, on a cloud provider's platform, to that provider's storage. The contrasting option, `external`, sends the data to the External Storage that `external_storage_id` names; that ID is found at `safeguards_storage.external.external_storage_id`. Kenji's entry should also note that a recent change may not have taken effect yet, and that Terraform reads these values only when `betas` includes `efs-2026-10-01`.